**I keep all our project IDs in one list and loop over it, filtering each Claude Enterprise Analytics API query by ID. Any reason that would break?**

Yes, because each project filter accepts one type of ID. Split the list by prefix first.

The project filter on user activity takes classic project IDs only, the ones that start with `claude_proj_`. Passing an ID that starts with `chan_` returns a 400 error.

The `project_id` filter on `/v1/organizations/analytics/projects`, the endpoint for the new projects experience, works the other way and takes `chan_` IDs only. That endpoint takes the same query parameters as the classic project usage endpoint, `/v1/organizations/analytics/apps/chat/projects`, so your request-building code can be shared as long as each ID goes to the endpoint that matches its type.